**I'm new to all this and wouldn't know what to ask Claude about my Bling account. Does Bling MCP come with anything ready-made?**

It does. Bling MCP, the Model Context Protocol connector that links a Bling ERP account to Claude, includes what its Claude marketplace listing calls "Pre-built Business Skills." These are ready-to-use workflows, so you have a starting point that you don't need to design yourself. The listing names three of them: Daily Retail Cockpit, Stockout Radar and Financial Health diagnostics. It introduces those names with the word "including," which presents them as examples of the workflows on offer.